A general counsel has one afternoon for a grid of 150 customer agreements. She wants to find the cells where her own judgment is actually required, such as the agreement whose assignment clause was drafted in a way nobody anticipated.

In the tabular-review skill of the corporate-legal plugin (Anthropic's claude-for-legal repository), the state that marks those cells is `needs_review`. It means something was found but a human must make the call. The skill directs Claude to use it for an edge case, for unusual drafting, or when the answer depends on a judgment that the schema doesn't capture. The schema is the typed list of columns the review answers. This differs from `unclear`, where something is there but can't be classified confidently, and from `not_present`, where the document was read and the clause is not there.